**Q: I'm putting together a data pack on a hotel owner. What numbers does Anthropic's datapack-builder skill want pulled out for that kind of business?**

The datapack-builder skill, part of the investment-banking plugin in Anthropic's financial-services GitHub repository, builds Excel workbooks of standardized financial data for investment committee review. It groups real estate and hospitality companies together and lists seven key metrics to capture:

- Properties, rooms and square footage
- Occupancy rates
- ADR (Average Daily Rate)
- RevPAR (Revenue per Available Room)
- NOI (Net Operating Income)
- Cap rates
- The FF&E reserve

The skill keeps separate metric lists for technology/SaaS, manufacturing/industrial and healthcare/services companies.